An HR researcher ran an employee listening study last quarter. He wants to run it again, repeat one block of questions, drop two outdated items, and add a few new ones.

He uses Remesh, where studies take the form of structured conversations with many participants, and he has the Remesh connector for Claude. Its tools for creating and editing conversations act on three things: conversations, sections, and messages.

The creation tools are `create_conversation`, `create_sections`, and `create_conversation_messages`. The copying tools are `duplicate_conversation`, `duplicate_section`, and `duplicate_message`. For removal there are `delete_section` and `delete_message`. The connector also lists `continue_auto_dg_flow`.

Going by the names, `duplicate_conversation` matches reusing last quarter's study, `duplicate_section` matches the repeated block, `delete_message` matches the outdated items, and `create_conversation_messages` matches the additions. The connector requires a Remesh subscription.